`voice:pushToTalk` is a Claude Code keybinding introduced in version 2.1.71. It makes the voice activation key rebindable in `keybindings.json`. The default key is space. Combinations of a modifier and a letter have zero typing interference; one example of such a combination is:

```
meta+k
```